`error_code: "registration_pending"` on a `503` from the Claude Plugins API reports a stored upload with one unfinished step: registering the new version's skills with claude.ai, which is what makes them usable by members. Only a plugin that is not pinned (setting `served_version_id` pins it) can return this error. Uploading the same files once more reruns the registration. It also stores another identical version that is normally served at once, so members can lose the plugin to content scanning.